Over $2.5M in annual recurring revenue (ARR) within five months of launch, with revenue growing 160% month over month: these figures come from Anthropic's case study on a business automation product built with Claude. The company behind them is Tasklet, a North American productivity startup whose agents run in the cloud and reason through tasks that users describe to them.